**Is there a way to roll out MCP connectors in Claude to our whole company from our SSO system? When did that show up?**

Yes. Anthropic announced enterprise-managed authorization for Claude as a beta on June 18, 2026. The feature lets admins provision MCP connectors for the entire organization through their identity provider (IdP). Okta is the first identity provider supported. The admin authorizes a connector once, and teams receive access through the IdP groups and roles they already have. The beta covers Team and Enterprise plans, and an organization has to apply for access before it can use it.